Each `/mnt/memory/<store>/` directory in a self-hosted Claude Managed Agents (beta) sandbox exists only while a worker holds the session. The worker creates it upon claiming the session. Removal happens on a graceful worker stop, or when the worker finishes with the session, which occurs in three cases: the session ends, you stop its work item, or the session stays idle for the worker's idle limit. Since the directory is just a local copy, deleting it at that point leaves the memories in the store intact.